**Private-access networking for Claude Gateway on Cloud Run**

Private-access networking is what lets corporate on-prem clients reach an internal-ingress Claude Gateway at its Cloud Run `run.app` URL. The README of the Claude Gateway Terraform module lists three parts:

1. A Private Service Connect endpoint for Google APIs, which is an internal VIP (virtual IP address) in the VPC.
2. A Cloud DNS private zone for `run.app` that resolves `*.run.app` to that endpoint IP.
3. On-prem routing to the endpoint over Cloud VPN or Interconnect.